**Q: Ran the Claude Security plugin twice on the same commit, got different findings. Bug?**

That is expected behavior. Scans by the Claude Security plugin for Claude Code are nondeterministic, meaning the same input does not always give the same output, so two scans of identical code can surface different findings. The plugin's README adds that the same scan finds more over time as models improve, and that running scans regularly builds coverage. A single run therefore may not surface everything that another run would, and repeated scans are how the README says coverage accumulates.